Inspecting incoming requests on his telemetry receiver, Sanjay finds JSON payloads from the Claude add-in for Excel. That puzzles him, because his Claude Enterprise administrator chose the Protobuf option when she set things up.

Nothing is misconfigured. For the custom OpenTelemetry collector of Claude for M365 (the Claude add-ins for Excel, PowerPoint, Word, and Outlook), the Claude admin console has a required setting named `otlp_protocol`. It accepts two values, `http/json` and `http/protobuf`. Unless Anthropic has turned on Protobuf export for the organization, the add-in sends OTLP/JSON, the JSON encoding of the OpenTelemetry protocol, whichever value is selected.

Sanjay should therefore expect OTLP/JSON until Anthropic turns on Protobuf export for his organization. The setting still has to be filled in, under Organization settings, Data and privacy, Monitoring, Office Agents.